**Q: Where's the reference implementation for SEP-2577? I wanted sample code to test against.**

The proposal doesn't require one. SEP-2577 (created 2026-04-14) only marks existing Model Context Protocol functionality, namely Roots, Sampling and Logging, as deprecated, and it introduces no new protocol behavior for a reference implementation to demonstrate. Its changes are `@deprecated` JSDoc annotations in the TypeScript schema and deprecation notices on the feature documentation pages. The annotation on the roots client capability looks like this:

```typescript
/**
 * Present if the client supports listing roots.
 *
 * @deprecated Deprecated as of this specification version. Will be included
 * in all versions released within one year, then may be removed.
 */
roots?: {
  listChanged?: boolean;
};
```